Usage and context window space can be consumed in a Claude Code session by something you never ran. Claude has to know which skills, agents, and commands it may invoke by itself, so their names and descriptions are included on each turn, and those tokens are counted. When such components belong to a plugin, this cost applies to all sessions for as long as the plugin is enabled.